**I'm new to this and all I have so far is a research goal, with no questions written. Can Claude help me get a Remesh study off the ground?**

It can, through the Remesh connector in the Claude marketplace, provided you have a Remesh subscription. Remesh is a research platform that runs structured conversations with hundreds of real participants at once. The connector's listing names four things you can do under "Design and launch": turn a research objective into a discussion guide, build and refine questions, recruit targeted audiences, and schedule conversations. Your goal is therefore enough of a starting point. It becomes the discussion guide, you revise the questions until they fit, and then you recruit the people you want to hear from and set a time for the conversation.